**Which freee products can be connected to Claude**

Five product names appear in English and seven in Japanese on the marketplace page that describes connecting freee to Claude. The five are Accounting, HR, Invoicing, Sales and Project Management, described as freee's product suite. The seven, offered in Japanese as some of the various products that can be connected, are freee会計, 人事労務, 請求書, 工数管理, 販売, IT管理 and サイン. Both lists belong to the listing for the freee plugin in the Claude marketplace.